# How to Map Who Can Use Each Plugin in a Claude Enterprise Organization

This procedure builds an access map with the Plugins API, which is available to Claude Enterprise organizations.

**1. Collect the inventory.** With the Python SDK, list the plugins in the organization's own marketplaces:

```python
client = anthropic.Anthropic()

plugins = client.organization.plugins.list(owner_type="organization", limit=20)

for plugin in plugins:
    print(f"{plugin.id}: {plugin.name}")
```

The loop fetches further pages automatically, so `limit=20` means 20 plugins per page and does not stop the listing at 20.

**2. Read the inventory correctly.** The underlying call, `GET /v1/organizations/plugins`, omits plugins that Anthropic publishes; the Analytics APIs report their usage. Unfamiliar names can appear too, since members and administrators are able to add plugins in claude.ai without going through a pipeline.

**3. Look up access by ownership.** For an organization-owned plugin, `GET /v1/organizations/plugins/{plugin_id}/installation_settings` shows who can use it. For a plugin that a member owns, `GET /v1/organizations/plugins/{plugin_id}/shares` shows who that member has shared it with.

**4. Correct what the API can change.** `POST /v1/organizations/plugins/{plugin_id}/installation_settings/{target}` sets access to an organization-owned plugin for the whole organization or for one group, and `DELETE` on that path removes either setting. Shares are read-only, so the map can report them but this API cannot edit them.

**5. Adjust marketplace defaults.** A marketplace can carry a default installation setting for its plugins. Find its ID with `GET /v1/organizations/plugin_marketplaces`, inspect it with `GET /v1/organizations/plugin_marketplaces/{marketplace_id}`, and set the default with a `POST` to that second path.